"We only accept connections from Anthropic's addresses, so can we drop the signature check?" No. The blocks `160.79.104.0/21` and `153.61.216.0/21` carry more than one kind of Anthropic outbound traffic, so a matching address doesn't show that a request is a hook delivery. For the AI security server that answers Inference hooks (Claude Enterprise only) with allow or deny verdicts, IP allowlisting narrows exposure but never stands in for verifying the `webhook-signature` header.